The owner of an internal HR server kept getting forwarded screenshots of a generic failure from staff who lacked access and didn't know whom to contact. They had clicked Connect on a managed connector's page in the company's third-party deployment of Claude Desktop, and the server had answered with HTTP 403.

Claude Desktop v6.28899.2 (2026-11-19) improved that error. If the response body was a JSON-RPC error, the error people saw could now show its message, which gave the server's owner a way to tell them whom to ask.

She had the server return its 403 with a JSON-RPC error body whose message named the team that granted access. The format mattered, because any other body showed the usual error.